**My friend wants to DM the Discord bot I connected to Claude Code. I assume I add her username to the allow list in the plugin's config file?**

Not her username. The top-level `allowFrom` in the Discord plugin's `~/.claude/channels/discord/access.json` is an array of user snowflakes, written as strings. A snowflake is Discord's permanent numeric ID for a user, whereas usernames can change. Users listed there are allowed to DM the bot, and `dmPolicy` sets how DMs from senders not in `allowFrom` are handled:

```json
{
  "dmPolicy": "pairing",
  "allowFrom": ["184695080709324800"]
}
```

With `"pairing"`, an unlisted sender receives a pairing code and the message is dropped; approving the code captures the snowflake automatically. With `allowlist`, such DMs are dropped silently. The third value, `disabled`, drops everything, including messages from allowlisted users.